On a warehouse inventory assistant written in Python, the stock-count lookup is slow. The developer switched to the async client, replaced `@beta_tool` with `@beta_async_tool`, and defined the function with `async def`. He expected Claude to carry on with other work during the lookup, yet nothing about the conversation's pacing changed.

Two unrelated things share the word "async" here. An async tool function is a property of the developer's own code. Async tools, by contrast, is a Messages API feature that lets Claude keep working while a slow tool runs. Defining a function as async doesn't turn that feature on.

With the Anthropic Python SDK's beta tool runner, the helper that executes tools and returns their results automatically, Claude waits for each tool's result however the function is declared. The runner doesn't support the Messages API feature, so using it requires a hand-written loop.